The design-space-explore skill in Claude for Manufacturing does not run analysis. Its products are the CAD variants and a manifest, a document describing those variants. Evaluation happens elsewhere: an analysis tool or a person examines each variant and returns results. A separate skill in the same plugin, `trade-study-report`, then consumes those results.